The team-chat security guidance in the partner-built Zoom plugin (GitHub repository anthropics/knowledge-work-plugins) covers logging among its operational practices. It recommends that a Zoom Team Chat integration log request IDs and correlation IDs, the identifiers used to trace requests. The same recommendation carries a warning to avoid logging tokens or PII, which stands for personally identifiable information.